**Q: I believe FastMCP resource functions can take a `Context` argument too, and that it isn't limited to tools. Is that right?**

Yes. FastMCP is the high-level framework in the official MCP Python SDK, and `Context` is the object it can inject into tools for capabilities such as logging and progress reporting. The Python guide in Anthropic's mcp-builder skill (anthropics/skills repository) shows a resource function that accepts it as well:

```python
@mcp.resource("config://settings/{key}")
async def get_setting(key: str, ctx: Context) -> str:
    '''Expose configuration as resources with context.'''
    settings = await load_settings()
    return json.dumps(settings.get(key, {}))
```

Here `key` comes from the URI template `config://settings/{key}`, and `ctx: Context` follows it in the signature. The function exposes a configuration value as a JSON string, falling back to an empty dict when the key is missing.